"Something went wrong starting a session. Try again in a moment." is the catch-all error in Claude Tag for session-start failures that don't map to a more specific message. Its cause varies, but it is usually transient. Mention Claude again in the same Slack thread before changing any configuration, since the retry usually clears it. When Claude can name the cause, such as an ungranted repository or a failed setup script, it posts a specific message instead, and that message has its own fix.